A veterinary scheduling assistant is moving from Claude Fable 5 to Claude Fable 5.1. It requires a booking tool call on every turn, falls back to another model when busy, and corrects typos in past messages. The developer asks what will break.

Each habit meets one of Claude Fable 5.1's three breaking changes:

1. Forced tool use, `tool_choice` of `any` or `tool`, returns a 400.
2. Thinking blocks, the model's returned reasoning, are bound to the producing model. Among other models, only Claude Mythos 5.1, Claude Fable 5.2 and Claude Mythos 5.2 read them, and the rest drop them.
3. Editing earlier turns invalidates thinking blocks.

The remaining surface matches Claude Fable 5: thinking always on, no prefill, no sampling parameters, a `refusal` stop reason, a 512-token cache minimum and the same tokenizer. Context is 1M by default, with 128K max output.